The Neon connector for Claude has tools for authentication, documentation and logs in its Claude marketplace tool list. The auth tools are `configure_neon_auth` and `get_neon_auth_config`. The documentation tools are `get_doc_resource` and `list_docs_resources`. The log tools are `list_log_fields` and `list_log_field_values`. A tool named `fetch` is also on the list. Users reach all of these by working with Neon projects through Claude.